A platform engineer named Dana ran an internal web service that she wanted to be called when certain things happened in Claude Code sessions. Her workaround was a small shell script on every developer's laptop whose only job was to forward data to the service and print the reply. Keeping that wrapper identical across machines was a chore.

HTTP hooks fit this setup. A hook in Claude Code runs in response to an event, such as a configuration file changing during a session. Claude Code 2.1.63 (February 28, 2026) added a kind of hook that does not run a shell command. An HTTP hook POSTs JSON to a URL and receives JSON back. Dana could point the hook at her service's URL, have the service accept the JSON request and answer in JSON, and retire the forwarding script on machines running 2.1.63 or later.